**IP allowlists and TLS fingerprints as access control for Anthropic requests**

An allowlist of Anthropic's outbound IP addresses, the ones it uses to call your systems, filters for requests that passed through Anthropic. It can't reveal which customer sent a request, because all customers share those addresses, so it shouldn't stand as a server's only access control. A TLS fingerprint such as JA3 or JA4 is not a way to identify these requests either. Anthropic can update its software at any time, and an update can alter the fingerprint.